**No session is running, but don't restart yet**

With clients stopped and a second terminal showing no session in the `running` state, idle sandboxes may still have memory store files to save. Give them a minute more than the `CMA_SANDBOX_MAX_IDLE` setting, or 2 minutes where that variable was never set. After the pause, run `docker compose stop sandbox`, followed by `docker compose up -d --force-recreate cma-server sandbox`. Self-hosted Claude Managed Agents on Docker Compose requires this routine every time you change the Files API (preview) storage setting, `files.store`.